**No need to clean up simulators after work**

Every evening Hannah, who builds a podcast app, goes through a checklist to power off the simulated phones that Claude started that day.

Claude Code Desktop does this for the simulators it booted. It shuts them down when she quits the app, when she archives every session that attached the simulator, and 10 minutes after she detaches a device from its iOS Simulator pane. One exception applies: if Device Hub (where Xcode 27 manages simulators) or Apple's Simulator app is running at that moment, Claude Code Desktop leaves its devices running.

The iOS Simulator pane is in public beta on macOS. Pro, Max, Ultra, Team, and Enterprise plans include it, apart from Enterprise organizations with a HIPAA configuration enabled, and it doesn't work with a third-party provider.